**Q: I'm new to Terraform and I'm setting up our Anthropic organization as code. Is there a resource for saying "this person belongs to this RBAC group"?**

Yes. The Anthropic Terraform provider includes a resource named `anthropic_beta_rbac_group_member`, which represents a User's membership in an RBAC Group. You identify the group with `rbac_group_id` and the person with `user_id`.

The provider manages an Anthropic organization and Claude Managed Agents resources as code, and `terraform init` installs it from the Terraform Registry for configurations that use `source = "anthropics/anthropic"`. That is the only official source address. Anthropic warns that a provider installed from any other address could read your Anthropic credentials. The provider is in public beta, so breaking changes may require updates to your configuration.